**Q: My understanding is that the Prior Authorization Review skill's audit document has to state up front that it's a draft and only covers Medicare policy. Do I have that right?**

A: You do. The audit justification document from the Prior Authorization Review skill (anthropics/healthcare) is required to open with this disclaimer header:

```
⚠️ AI-ASSISTED DRAFT - REVIEW REQUIRED
Coverage policies reflect Medicare LCDs/NCDs only. If this review is for a
commercial or Medicare Advantage plan, payer-specific policies were not applied.
All decisions require human clinical review before finalization.
```

It makes three points. The coverage policies used are Medicare LCDs and NCDs only. For a commercial or Medicare Advantage review, the payer's own policies were not applied. Every decision needs human clinical review before it is finalized.